Fifteen minutes is the limit for a daily sync, and conversations that arise during it should move offline. Attention belongs on blockers, since they are the most valuable part of the meeting, and the facilitator should record them and check that they get resolved. If the team has nothing to sync on, the meeting should be called off. Anthropic's product-management plugin sets out these stand-up facilitation tips in its stakeholder-update skill.